The New Relic connector for Claude has prerequisites that its marketplace listing sets out under "Before you connect." The user needs a New Relic account. MCP access, a setting in the organization's feature control manager, must be enabled, and it is on by default. The user's role must also carry MCP read permission. A separate requirement, the Advanced Compute add-on, applies to the AI analysis tools.